**Q: I've been using Claude for a while and have some longer thoughts and a few ideas for improving it. I figured the thumbs down button was the only way to give feedback. Is there anywhere I can actually write to someone?**

There is an email address for that: feedback@anthropic.com. Anthropic invites you to write there with your thoughts or suggestions about Claude. The thumbs down button is a separate option that tells Anthropic a particular response was unhelpful. Use the button when you want to mark one specific reply, and use the email when you want to explain your thoughts or propose ideas.